Before installing a plugin on the department's shared workstation, a research software engineer named Priya wants to know which tools its proof-writing skill can touch and whether Claude could launch it unprompted.

For the solo skill of the math-proof plugin in anthropics/claude-plugins-official, the answer is in the frontmatter, the settings block at the top of its `SKILL.md` file:

```
disable-model-invocation: true
disallowed-tools: WebSearch, WebFetch, AskUserQuestion
allowed-tools: Read, Write, Edit, Glob, Grep, Bash(mkdir *), Bash(cp *), Bash(cmp *)
```

The first line disables model invocation of the skill. The second disallows web search, web fetching and the tool for asking the user questions. The third allows reading, writing, editing and searching files, plus three shell commands: `mkdir`, `cp` and `cmp`. These limits match the skill's design as an unattended, pure reasoning task.